A software vendor sells a Claude-based scheduling tool to many businesses. One of them has supplied its own encryption key, and the vendor's backend developer, Idris, wants to tie that key to this customer so it can't be attached to a different customer's Workspace.

The `user_profile_id` parameter of the Claude API's `POST /v1/organizations/external_keys` does this. A user profile represents one of your customers, so a customer's key should be bound to that customer's user profile when the external key config is created. A bound key can only be attached to a Workspace that has the same user profile. The binding cannot be changed later, so Idris should double-check the ID before sending:

```json
{
  "provider_config": {
    "type": "aws",
    "kms_arn": "arn:aws:kms:us-east-1:111122223333:key/abcd1234-5678-90ab-cdef-000011112222"
  },
  "user_profile_id": "uprof_01SDCCSbTxrXDpWc1phhtcfK"
}
```